**How to pick out the QC gene sets in mouse and human data**

Three of the quality metrics used by the single-cell-rna-qc skill, part of the bio-research plugin in Anthropic's knowledge-work-plugins repository, are percentages of a cell's counts that come from one family of genes. Each family is found by its gene names. The skill's scverse QC guidelines give the patterns below.

1. **Find the mitochondrial genes.** The prefix depends on the species. Mouse names begin with lowercase 'mt-', as in mt-Nd1 and mt-Co1. Human names begin with uppercase 'MT-', as in MT-ND1 and MT-CO1.

2. **Find the ribosomal protein genes.** Names starting with 'Rpl' or 'RPL' belong to the large subunit, and names starting with 'Rps' or 'RPS' belong to the small subunit.

3. **Find the hemoglobin genes.** Match the names against one of these patterns, which leave out Hbp1/HBP1:

```
^Hb[^(p)]
^HB[^(P)]
```

4. **Compute each set's percentage of the cell's counts.**

5. **Read the ribosomal figure with care.** The guidelines say it can indicate either cell state or contamination. A high percentage is not always a fault, because metabolically active cells have more ribosomes.

6. **Check the hemoglobin figure against the sample type.** In a non-blood tissue, hemoglobin counts indicate blood contamination. The guidelines call this check particularly important for tissue samples such as brain and liver.